# Design note: dividing control over Claude Code in Claude Enterprise

**Context.** Our company is moving Claude Code from Claude Console (API) to Claude Enterprise. We need to decide who administers what, which models people use, and which MCP (Model Context Protocol) servers are permitted.

**Administration.** We will use custom roles, the role-based access control (RBAC) feature of Enterprise plans. A custom role can delegate a specific admin area without granting the Owner role. Finance will receive billing, the IT help desk will receive user management, and the identity team will receive identity. Custom roles also scope feature access by group, which we will use to grant Claude Code to the engineering groups.

**Models.** Claude Enterprise has two separate model controls, and they apply to different products. The organization default model is set from the admin console and applies to chat and Cowork. Model selection in Claude Code is restricted with `availableModels` in managed settings. We will configure both, since one is a default for chat and Cowork and the other is a restriction on Claude Code. Console has no native UI for model governance.

**MCP servers.** Permission and distribution use different mechanisms. The settings `allowedMcpServers` and `deniedMcpServers` determine which servers Claude Code is allowed to use. The file `managed-mcp.json` deploys pre-approved servers to the entire organization. The platform team will maintain the allowed list and will ship the approved servers through `managed-mcp.json`.

**Alternative rejected.** Making the finance and IT leads Owners would also have given them admin access. We rejected this because custom roles can hand over billing or user management individually.